**IT governance controls in Major**

Major, an enterprise app-building platform powered by Claude, gives IT departments three named controls. Its Claude Marketplace listing cites role-based access, per-tool permissions, and SSO/SCIM, meaning single sign-on and System for Cross-domain Identity Management. According to the listing, these controls let IT govern two things: what gets built on Major and who uses it.